**The `/screen` command in Anthropic's equity-research plugin**

Anthropic's GitHub repository anthropics/financial-services, titled Claude for Financial Services, groups skills, slash commands and data connectors into vertical plugins, bundled by financial-services vertical. The equity-research vertical plugin includes a slash command, `/screen`, which runs a stock screen or generates investment ideas. It is defined in `plugins/vertical-plugins/equity-research/commands/screen.md`, a short file that reads in full:

```markdown
---
description: Run a stock screen or generate investment ideas
argument-hint: "[screen criteria, e.g. 'undervalued midcap tech']"
---

Load the `idea-generation` skill and run quantitative screens or thematic sweeps to surface new investment ideas.

If criteria are provided, use them. Otherwise ask the user what they're looking for (long/short, sector, style, theme).
```

The block between the two `---` lines holds a one-line description and an argument hint. The hint shows that the text supplied with the command is a set of screen criteria, and it offers 'undervalued midcap tech' as a sample.

Two instructions to Claude follow. The first names the skill to load, `idea-generation`, and gives two ways of finding new investment ideas: quantitative screens or thematic sweeps. The second covers the argument. Criteria that the user has supplied are to be used. When none are supplied, Claude is to ask the user what they are looking for, along four lines: long/short, sector, style and theme.

The repository's README says that nothing in it constitutes investment, legal, tax or accounting advice. It states that the repository's agents draft analyst work product for review by a qualified professional and do not make investment recommendations.